Fast mode on Claude Platform is eligible for zero data retention (ZDR). The feature, which gives supported Claude models higher output tokens per second, goes through the same Messages API endpoint and only makes inference faster. ZDR applies regardless of the speed setting on the request. The eligibility carries one condition: restrictions apply to Covered Models.